"I need a tent, sleeping bag, and stove for a weekend trip with two kids" is Anthropic's example of a request covering several items at once. An agent can take it from there by searching the catalog, putting together the right set of products, shaping suggestions around the preferences it remembers, and displaying products, comparisons and the cart inside the conversation in more than text form. It then passes the cart it has built to checkout. These abilities belong to the shopping agent in Anthropic's commerce blueprint.